**Which error code means async tools were refused at session creation?**

*Writing error handling for Claude Managed Agents (beta). What should I match on when a new session can't have async tools?*

Look for HTTP status 400 with the error code `async_tools_unsupported`. Two different problems share that code, so read the message to tell them apart:

- A message containing `does not support async tools` points to a model. The message names it.
- A message containing `is not available for this session` means Anthropic doesn't offer async tools to you or for that session's configuration, or has stopped offering them.

Both strings are only part of the message, so test for a substring and not for equality. In either case, leaving out the `async_tools` field is one valid fix.